**Vani by Zoho: building a workspace from a description**

Vani by Zoho is a plugin in the Claude marketplace, found at claude.com/marketplace/plugins/vani. Its listing sums up its purpose in one line: "Create diagrams, visualize workflows, and manage Spaces in Vani." The page carries an "Add to Claude" link.

The central idea, as the listing presents it, is that a person who has connected Vani to Claude builds a workspace by describing it. The user says what is needed, and the Space takes shape. A Space is the place in Vani where that content appears, and the listing names diagrams, shapes, text, connectors and Kanban boards as things it can hold, adding "and more". The listing also says that this happens "without leaving the chat".

The plugin exposes named tools. Eight of them concern visual and structured content. Six of the eight begin with the verb create:

- `createFlowchart`
- `createMindmap`
- `createKanban`
- `createTable`
- `createStack`
- `createConnection`

The other two in this group use different verbs: `applyTextStyle` and `batchUpdateData`.

Several of these names echo the wording of the listing's description. Kanban boards appear there, and the tool list has `createKanban`. Diagrams and workflows appear in the one-line summary, and the tool list has `createFlowchart` and `createMindmap`. Text is among the things that a Space can hold, and `applyTextStyle` carries the word in its name.